Provider matching is a requirement on the eval runner, the script that runs a Claude app against each test input. An app may call Claude through the first-party Anthropic API, Claude Platform on AWS, Amazon Bedrock, Vertex AI or Foundry. Whichever one the app uses, any code written for the runner has to use that provider's client class and its model-ID format. The rule extends to judge calls, meaning the calls that ask a model to grade the app's outputs.